Raj is an engineering director who wants tech leads to be able to dismiss automated review comments, but never on code that they wrote themselves. So far he has relied on an honor system.

Claude Approvals can enforce it through the `findings` key, which says who may close a finding that a classifier reports as a review thread. In `.claude/approvals.yml`, write it beside `verdict` on a rule with no `if`:

```yaml
    findings:
      resolution:
        claude/code_review: [acme/leads, "!pr/authors"]
```

This lets the `acme/leads` GitHub team close Code Review's findings, excluding the pull request's authors. The quoted `"!pr/authors"` item takes those accounts away from the list, and only accounts with write access to the repository count. Raj should keep the list short, since listed users can pass a failed review by closing findings with nothing fixed.